An immediate first fragment and longer fragments after it are the signs of unbuffered tool input on a Claude API stream. The block still opens with `content_block_start`, continues with repeated `input_json_delta` events that carry the input, and closes with `content_block_stop`. Timing and the validation guarantee are the only two things that differ from the buffered default. A tool gets this behavior from `eager_input_streaming: true`, although a tool that also has `strict: true` may deliver its input at the end on Claude Opus 5.6 and Claude Sonnet 5.6.